# When the label read never finished

A logistics company's dashboard shows occasional uploads for which no classification was ever examined. The engineer assumes those files are corrupt and starts asking colleagues to re-export them.

The uploads reach the company's AI security server through Inference hooks, which let a Claude Enterprise organization allow or deny requests. In a file frame, sent when file checks (beta) cover an upload, `sensitivity_labels.type` of `not_checked` says that Anthropic didn't read the Microsoft Purview labels or that the read didn't finish. Problems that lie in the file are reported under a different type, `unreadable`.

The `reason` on `not_checked` narrows it down:

| `reason` | Meaning |
| --- | --- |
| `time_limit` | The read ran out of time; Anthropic waits 1 second for labels. |
| `failed` | The read failed, was skipped, or gave an answer Anthropic couldn't rely on. |
| `not_supported` | The upload route doesn't read labels. |
| `null` | No other reason fits. |

Grouping the dashboard by `reason` exposes the cause.